**Removing Claude Code managed settings also affects Claude Desktop**

Deleting `managed-settings.json`, the MDM profile, or the registry policy for Claude Code changes more than the terminal. Code sessions in Claude Desktop on the same computer lose those rules too. A rule can remain in two ways. First, restrictions placed in the Enterprise Admin Console's JSON continue to apply in Code sessions, provided Claude Desktop is version 19.56994.0 or later. Second, a rule holds if a field on the console's **Desktop 3P** pages sets it.